Zoom OAuth tokens must be encrypted at rest, according to "Building a SaaS App with Zoom OAuth Integration", a guide that ships in the partner-built Zoom plugin of Anthropic's knowledge-work-plugins repository. Its sample meets the requirement with Node.js `crypto`: an `aes-256-cbc` cipher is built from the key in the `CIPHER_KEY` environment variable, and the UTF-8 text comes out as hex.

```javascript
const cipher = crypto.createCipher('aes-256-cbc', process.env.CIPHER_KEY);
return cipher.update(text, 'utf8', 'hex') + cipher.final('hex');
```

Those two lines form the body of the guide's helper function, `encrypt(text)`.